Noor manages the Linux workstations in a data science lab whose Claude Desktop setup is moving from a cloud provider to Claude Enterprise. She pushed the migration keys to a test machine, and the app behaved as though none of them existed.

Claude Desktop on Linux is in beta, and the migration follows the same steps as on other platforms. The keys go in as JSON in `/etc/claude-desktop/managed-settings.json`, a root-owned file. When that file doesn't meet the ownership and permission rules, Claude ignores every key in it, so ownership and permissions are the first thing Noor should check on the test machine. Each workstation also needs an unlocked desktop keyring, for example GNOME Keyring or KDE Wallet, which lets Claude protect what it saves.